The Claude Science desktop app for Windows carries a code signature from Anthropic, PBC. Where security software allows apps by their signature, the rule should name that publisher instead of one exact certificate. A renewed certificate has a new thumbprint, so a rule tied to a single certificate wouldn't match it. The guidance is for the standalone app, which has closed; access ended on December 16, 2026 (January 8, 2027 for Enterprise), and Claude Science is now in Claude.